Swapping the model for one session is allowed in Claude Managed Agents (beta); removing it is not, since no session can run without one. A system prompt or a skill list may be emptied through the per-session `agent_with_overrides` object, but the same treatment of `model` is refused. A developer who sends `null` for that field (`None` in Python) gets an HTTP 400 response, and the error it carries is `agent_model_required`.